**Q: Where do the tool methods actually live in a Rust MCP server? I can't work out what the main struct should look like.**

They go in an impl block on your server struct. In the Model Context Protocol weather example using the `rmcp` crate, the struct derives `Clone` and holds one field of type `ToolRouter<Weather>`. The impl block containing the tools is annotated with `#[tool_router(router = tool_router)]`, and the constructor fills the field by calling `Self::tool_router()`:

```rust
#[derive(Clone)]
pub struct Weather {
    tool_router: ToolRouter<Weather>,
}

#[tool_router(router = tool_router)]
impl Weather {
    fn new() -> Self {
        Self {
            tool_router: Self::tool_router(),
        }
    }
    // tool methods go here
}
```

`ToolRouter` is imported from `rmcp::handler::server::router::tool`, and the `tool_router` macro comes from the `rmcp` crate root.